A backend developer keeps a log viewer open next to his conversation in Claude Code, and it feels cramped. His workaround has been to stretch the whole terminal window.

The viewer is a pane drawn by a mod, a plugin that adds its own interface to Claude Code, and a pane can be resized from the keyboard. The pane needs keyboard focus first, which Ctrl+X then Tab gives it. Then he presses Ctrl+X followed by an arrow key:

- Left or Up gives the pane more room.
- Right or Down gives the room back.

There is a ceiling on the width. A pane that sits beside the transcript, as it does in a wide fullscreen terminal, stops widening at 45% of the terminal's width. If Ctrl+X then Left has no further effect on his sidebar, it may have reached that limit.